The vision container for Claude Fable 5.1 is a container that the model, running as an agent, can access while working on complex visual inputs such as dense charts. It needs two things. The first is the raw visual files, whether images or videos. The second is a set of basic image-processing libraries, of which PIL and OpenCV are examples. With both present, the model can iteratively analyze, crop, and visually verify what it sees.